**Where in the reply do I look to tell that the `compact_20260112` edit actually fired?**

Look at the first item of `content`. Threshold compaction, a beta feature of the Claude Messages API enabled with the `compact-2026-01-12` header, summarizes older context when input tokens reach the trigger, 150,000 by default. When it fires, the assistant response begins with a block of type `compaction`, and that block's own `content` field holds the summary text. In the typical output below, a `text` block with the reply follows it:

```json
{
  "content": [
    {"type": "compaction", "content": "Summary of the conversation: The user is building an inventory app..."},
    {"type": "text", "text": "Picking up from the database schema..."}
  ]
}
```

With `pause_after_compaction` enabled, the paused response contains only the compaction block.